**Q: I run Claude Code headless in CI and parse its JSON stream. How can my script detect that a plugin's dependencies weren't met?**

Read the init event. Claude Code 2.1.111 (April 16, 2026) changed headless runs that use `--output-format stream-json` so that the init event includes a `plugin_errors` field. The condition for it is specific: the field is included when plugins are demoted for unsatisfied dependencies.

In practice, keep `--output-format stream-json` in your headless command, find the init event in the stream, and have your script check it for `plugin_errors`. Make sure the CI image has Claude Code 2.1.111 or later, which `claude --version` will show.